**Designing a table for saved chats. For Claude's compaction summary, is a single text column enough?**

One column for the summary text would lose the signature. On-demand compaction, a Claude API beta, returns a block with three fields: `type`, the readable summary in `content`, and a `signature`. You have to resend it exactly as the API returned it, so store the whole object:

```json
{
  "type": "compaction",
  "content": "Summary of the conversation: the user is designing the data model for a recipe app.",
  "signature": "EuYBCkQY..."
}
```

When you load a saved chat, place that block first in `messages`. Once the block has replaced the summarized messages, every later request carries exactly one `compaction` block and the `compact-2026-09-04` beta header, including ordinary chat turns that don't ask for a new summary.